**Q: If my Windows app grabs raw Zoom data through the recording route, I lose the local .mp4, but the host can still record to the cloud, correct? And what do people see if I go the streaming route instead?**

Correct on both counts. In the Zoom Meeting SDK, Raw Recording (raw data access through local recording permission) disables local `.mp4` recording for the SDK user, while the host can still cloud record. With Raw Streaming (raw data access through live streaming permission), other participants see a "live streaming" notification instead of a "recording" one. The Windows raw video capture guide in the Zoom plugin from Anthropic's knowledge-work-plugins repository lists these as key differences between the two methods.